The Workflow tool in Claude's Python orchestration mode example runs subtasks as parallel subagents. While the mode is on, `claude-opus-5-6`, the model the example uses, is expected to call it without being asked. That call is the middle step of three: a few bash commands to scout the task come before it, and a final answer synthesized from the subagent reports comes after. Requests that are trivial or conversational skip the fan-out and are handled solo, following the mode reminder, a mid-conversation system message that needs a supporting model and platform.